**I maintain our Claude API integration and was asked to cut spend. Lowering effort is a tiny config change, so can I slip it in and see whether anyone notices?**

Please don't. Effort is one of the tradeoff levers on the Claude API, along with budgets, model choice and multi-model architectures. All four save money by giving up some accuracy, which sets them apart from free wins such as prompt caching. Measure what the lower effort setting costs in quality by running your eval, then present that figure beside the savings. The person who owns the product's quality should accept the trade explicitly before it ships. A silent change leaves the team with reduced accuracy that nobody agreed to. Handle a tighter budget, a different model or a multi-model design the same way.